A platform engineer keeps a complete custom prompt for a review agent in `./prompts/review.txt`. Each pipeline job needs one extra line, so her script copies the file and concatenates the line before launching Claude Code.

The copy is unnecessary, because Claude Code's system prompt flags can be combined. Passing `--append-system-prompt` or `--append-system-prompt-file` together with `--system-prompt` or `--system-prompt-file` replaces the default prompt and still appends her text:

```bash
claude -p --system-prompt-file ./prompts/review.txt --append-system-prompt "Always use TypeScript" "Review this change"
```

Here `-p` prints a response without interactive mode. The replacement drops all of the default prompt, including tool guidance and safety instructions, so her file has to supply what the task needs.

With Claude Code v2.1.283 or later, a flag can also be paired with its own file form, such as `--append-system-prompt` with `--append-system-prompt-file`, and Claude Code uses both.